Code that appends system instructions to `messages` on the Claude API with Claude Opus 5.6, Claude Sonnet 5.6, Claude Fable 5.2, or Claude Mythos 5.2 uses models missing from the Amazon Bedrock list for that capability. Nine models are listed there, all via the Messages API: Claude Haiku 5.5, Claude Sonnet 5.5, Claude Opus 4.8, 5 and 5.5, Claude Mythos 5 and 5.1, and Claude Fable 5 and 5.1. This is the Amazon Bedrock availability of mid-conversation system messages; the `bedrock-runtime` offering has a different list.